A server error while creating a plugin in a Claude Enterprise organization does not prove that nothing was saved. For most `5xx` responses from the Plugins API's `POST /v1/organizations/plugins`, the plugin may exist, so check whether the upload was stored. One case is certain: the plugin exists but its registration is unfinished. There, repeating the create call is wrong, and the identical files should go up as a version of `details.plugin_id`. That case is reported as `503` `registration_pending`.